Fifteen seconds after clicking **Add**, the IT developer at a bakery chain is still waiting and wonders whether his Azure key was rejected. On Claude Enterprise, the check that follows adding a customer-managed encryption key (CMEK) can take up to 30 seconds, so the wait is normal.

One of two messages ends it. **Encryption key configured.** means success, and he clicks **Done**. **The encryption key couldn't be added.** means failure, and he finds the cause and retries; a missing `anthropic-org-<ORGANIZATION_UUID>=true` tag on the Azure Key Vault key is one thing that makes verification fail.

When a store manager asks what is now covered, he explains that the key protects data written from then on. He also tells users which features changed, since adding the key affects everyone in the organization.